`block.kind() == "fallback"` identifies the `fallback` block in a Claude API response that used server-side refusal fallbacks (beta `server-side-fallback-2026-07-01`), as read with the beta Rust SDK. Any thinking and tool calls located before that block were produced by the model that refused. Take them out of `message.content` before calling `tool_uses()` or `add_message()`. The `fallback` block itself stays in the content.

```rust
for block in &message.content {
    if block.kind() == "fallback" {
        // earlier thinking and tool calls came from the model that refused
    }
}
```